**`clientCapabilities` and the response stream**

`clientCapabilities`, declared per request in `RequestMetaObject` (the request's `_meta`), determines what a Model Context Protocol (MCP) server may put in its response stream under SEP-2575 (created 2025-06-18). That control extends to server-to-client interactions. SEP-2322, known as MRTR, defines how those interactions are embedded inline in responses via `IncompleteResult`, and SEP-2575 adds that the capabilities declared on the request govern them. SEP-2575 is retained as a historical record, with the current MCP specification as the authority.